Code that handles desktop control for a model such as `claude-opus-5-6` should expect more than one tool call per turn. With the computer use toolset, `computer_toolset_20260801`, a Claude API response often holds multiple `tool_use` blocks, each identifying its member tool in `name` and tagged `"toolset_name": "computer"`. The `content` below asks for a click followed by a fresh view of the screen. Issuing multiple calls together in one turn is called a batch action.

```json
[
  {
    "type": "tool_use",
    "id": "toolu_01WkoTUvSHDzTBu2xnGk8Ep8",
    "name": "left_click",
    "toolset_name": "computer",
    "input": { "coordinate": [512, 742] }
  },
  {
    "type": "tool_use",
    "id": "toolu_017nJn3RgSCkTMwuZDb4uUov",
    "name": "screenshot",
    "toolset_name": "computer",
    "input": {}
  }
]
```